The owner of a small language school has asked her contractor, Diego, to let visitors to the school's public website reach staff through Zoom's support service, by chat or by video. The site is the school's own and runs outside the Zoom application.

Diego's case is what the `contact-center/web` skill calls an external website embed, one of three integration modes it describes for Zoom Contact Center. The skill is part of the partner-built Zoom plugin for Claude in Anthropic's knowledge-work-plugins repository. For this mode it names two approaches: the Campaign SDK and web scripts, which it calls the `zoomCampaignSdk` pattern, and the video client initialization pattern. The Zoom Apps SDK engagement APIs are listed for a different mode, apps inside the Zoom client. If Diego takes the Campaign SDK route, the skill adds a hard guardrail: calls must be gated behind `zoomCampaignSdk:ready`.